Priya builds a grocery-ordering connector for Claude. While testing it, she asks Claude to show her cart, adds oat milk, and asks again. Now two carts sit in the chat, and the buttons on both still work. She goes looking for a call that removes the first one.

That call doesn't exist. Her cart is an MCP App widget, and Claude mounts a separate iframe in the conversation each time it calls a tool that renders an MCP App. The host offers no API that unmounts earlier instances when a newer one appears, so several live copies staying in the conversation is the default behavior.

The fix belongs in her own code. With the instance supersession pattern, her server stamps each tool result with an ordering key, the copies compare keys over a `BroadcastChannel`, and the older copies disable themselves.